Part 2 of the cold-start-interview skill in the ip-legal plugin (GitHub repository anthropics/claude-for-legal) is titled "Jurisdiction footprint" and is budgeted at 1-2 minutes. It asks the user three things: where their marks are registered, where their patents are granted, and where they enforce. The skill instructs Claude to put all three subquestions in one batch. If the user practices only one area of intellectual property, Claude asks only the subquestion relevant to that area.